Before tightening his university lab's model list in Claude Code, sysadmin Viktor has two worries. Some scripts pass the long, date-stamped ID `claude-opus-4-5-20251101`, and he doesn't know what a short family name will mean under strict matching.

The setting is `availableModelsMatch`, which controls how `availableModels` entries match. It is managed-only and requires Claude Code v2.1.283 or later.

```json
{
  "availableModels": ["claude-opus-4-5", "sonnet"],
  "availableModelsMatch": "exact"
}
```

With `"exact"`, the entry `"claude-opus-4-5"` still permits its dated Anthropic model ID, `claude-opus-4-5-20251101`, so the scripts' model stays allowed.

A family alias such as `"opus"` or `"sonnet"` still permits the whole family, unless another entry names a model in that family. In Viktor's list no other entry names a Sonnet model, so all Sonnet versions remain permitted.